The treasurer of a small animal rescue charity has to approve anything new that the volunteers use. One of them wants to build a website through Claude, and the treasurer asks what it costs, what sign-up is needed, and whether a half-finished page could appear in public unannounced.

The tool in question is WeInc, a connector in the Claude marketplace that makes and publishes websites from a chat. It requires a WeInc account, which is free to create at my.we.inc, and the user signs in once.

On cost, WeInc's listing says that making and changing sites is free. On accidental publishing, the listing says that Claude asks before anything goes live, so the volunteer is asked before a draft goes public.